Adding or removing a plugin's MCP server, or the `LSP` tool, during a Claude Code session invalidates the prompt cache, so the next message re-reads the whole conversation. A plugin reload that would do this prints a warning starting with `This reload changes MCP tools (...)`, `This reload adds the LSP tool`, or `This reload removes the LSP tool`. You have two ways forward. One is to start a new session, and the other is to activate the plugin anyway with the force flag:

```text
/reload-plugins --force
```